**Who needs to be around when we test our new Claude Enterprise MCP tunnel, and does timing matter?**

Plan for two roles: a member of your organization working in claude.ai, and the engineer with access to the deployment's logs. The member opens their connector settings in claude.ai, finds the connector for the tunneled MCP server, and clicks **Connect** to sign in. Once signed in, the member asks Claude to use one of that connector's tools. Timing matters for the engineer, who has to check the log of `mcp-proxy`, the tunnel stack's proxy, within 2 minutes of the call. Have the member tell you the moment the call goes out so that you can look for its `request completed` line straight away.